Samira's database plugin failed to start its helper process a few minutes ago. She reopens Claude Code to copy the error for a bug report, but a different line appears:

```text
Skipping connection (recent failure cached; retries automatically in 15 min, or edit the plugin config to retry now)
```

The helper is a stdio MCP server that the plugin provides to give Claude tools. Claude Code didn't start it this time, because a connection to that server failed less than 15 minutes earlier. The skip message takes the place of the error from the failed connection, which explains why she can't see the original text. To get a real error, she triggers a new attempt: in an interactive session she runs `/mcp`, picks the server, and chooses **Reconnect**. If that attempt fails as well, Claude Code reports its error instead of the skip message.